`const apiError = result.result.error.error;` extracts the API error from an `"errored"` result of Claude's Message Batches API in TypeScript. The property name `error` occurs twice because the API error is nested two levels deep. Comparing `apiError.type` with `"invalid_request_error"` then divides validation errors from server errors. In this snippet, `result` is one item from `client.messages.batches.results()`.

```typescript
if (result.result.type === "errored") {
  const apiError = result.result.error.error;
  if (apiError.type === "invalid_request_error") {
    console.log(`[${result.custom_id}] Validation error`);
  } else {
    console.log(`[${result.custom_id}] Server error`);
  }
}
```